**Worked example: a 4-minute test run in three requests**

A coding agent on the Claude Messages API has a `run_tests` tool that takes 4 minutes. It uses async tools, which let the application mark a call as running and supply the outcome later. The `tools` array holds `run_tests` and the wait tool, `{ "type": "wait_20261101", "name": "wait" }`.

**Request 1.** The application sends the user's task, and Claude calls `run_tests`.

**Request 2.** Without waiting for the tests, the application appends a result for that call with `status: "running"`. Claude says that the tests are running and then calls `wait`.

**The gap.** The application does not answer `wait` yet. For the 4 minutes that the tests need, no API request is open at all.

**Request 3.** The tests finish, and the application sends one `user` message with two results, one for `wait` and a second one for `run_tests`:

```json
{ "role": "user", "content": [
  { "type": "tool_result", "tool_use_id": "toolu_02", "content": "A result arrived." },
  { "type": "tool_result", "tool_use_id": "toolu_01", "content": "227 passed, 1 failed: test_login" }
] }
```

Here `toolu_02` is the `wait` call and `toolu_01` is the original `run_tests` call. Claude reports which test failed.

Request 2 can also end in two other ways. If Claude has further work, it calls other tools in place of `wait`; the application answers them normally and adds the test outcome to the next message it sends after the tests complete. If Claude has something to tell the user, it may say it and call no tool. The job is still alive in that case, and the application delivers the test outcome in a new `user` message.